fakechat, a Claude Code plugin with a browser UI for testing the channel contract, treats incoming and outgoing files differently. Inbound images and files are saved to the directory below, and the saved path is included in the notification:

```
~/.claude/channels/fakechat/inbox/
```

Outbound files are copied to `outbox/` and served over HTTP.